A head of security is building a quarterly dashboard and wants numbers that show whether scheduled vulnerability scanning is working. Anthropic's AI-native SDLC playbook lists four measures for recurring codebase scans such as those run by Claude Security.

Two are leading indicators, read from the scan history and PR metadata. The first is the share of connected repositories that are on a schedule. The second is the time from a finding being reported to its patch entering the PR review gate.

Two are lagging indicators. One sets the vulnerabilities found by the scheduled scan against those found in production or by external report, using the incident tracker. The other is the trend in findings per scan on repositories that have been through several runs. The playbook expects that trend to fall as fixes and evals, the tests added for each fixed vulnerability class, accumulate.